After a Claude Managed Agents agent has written a file to `/mnt/session/outputs/`, a developer can fetch its content through the Files API. The request is a `GET` to `/v1/files/{id}/content`, and the `/content` suffix is what separates it from the metadata request at `/v1/files/{id}`. SDK users receive a `Response` from the corresponding beta method, `client.beta.files.download(id)`, with the file's ID as the argument.